Getting schema-conforming JSON from Claude in Java with a raw schema (structured outputs) starts with a client from `AnthropicOkHttpClient.fromEnv()` and two imports from the Claude Java SDK:

```java
import com.anthropic.models.messages.JsonOutputFormat;
import com.anthropic.models.messages.OutputConfig;
```

The schema is wrapped by `JsonOutputFormat.builder().schema(schema).build()`, and that format is given to the `.format(...)` method while building an `OutputConfig`. The finished `outputConfig` then joins the model, the token limit and the user message in `MessageCreateParams`:

```java
MessageCreateParams.builder()
    .model(Model.CLAUDE_OPUS_5_6)
    .maxTokens(1024)
    .outputConfig(outputConfig)
    .addUserMessage("...")
    .build();
```